**Decision guide: which tunnel and which destination for the MCP tunnels `setup` command**

Before provisioning an MCP tunnel on Claude Platform (research preview), two choices shape how you call `setup init`, the subcommand that generates a CA and server certificate, registers the CA, fetches the tunnel token and saves the results.

*Do you already have a tunnel?*

- Yes: pass its ID, which looks like `tnl_...`, with `--tunnel-id`, or put it in the `TUNNEL_ID` environment variable. The command attaches to that tunnel.
- No: leave the flag out and a new tunnel is created.
- You ran the command earlier without an ID: leave the flag out again. A tunnel ID already stored in the output is picked up and reused on re-runs.

*Where should the results go?*

The `--output` flag accepts two forms, `dir:/path` for a directory and `k8s-secret:NAME` for a Kubernetes secret.

- Running in a Kubernetes pod: the environment is auto-detected and the default, `k8s-secret:mcp-tunnel`, applies if you say nothing.
- Deploying with the Helm chart: the chart passes `k8s-secret:<release>` for you, and its hooks and CronJobs invoke the `setup` binary from the `mcp-proxy` image.
- Running anywhere else: the flag is required, so name a destination explicitly.

The two choices are linked. Reuse of a stored tunnel ID depends on the output holding that ID, so point re-runs at the destination you used the first time. The companion subcommand `setup renew-cert` takes an `--output` flag with the same forms and the same default.